Direct application to Anthropic is a way for the customers of a Claude Platform vendor, called end customers, to obtain zero data retention (ZDR) on Covered Models. It applies only to vendors that Anthropic told to use it. The vendor's part is to send each end customer an enrollment link and then, once Anthropic has approved that customer, to move the customer's traffic. Anthropic reviews every application, and a review can take several weeks.